**Can a link put a command in the prompt box?**

Yes, a shared link can fill Claude Desktop's prompt box with text that acts as a command, but nothing runs unless the user sends it. This can happen when the prefilled text begins with `/`. By contrast, Desktop treats an opening `!` or a file mention with `@` as ordinary text. These rules cover prompts supplied through the `q` parameter of a `claude://code/new` SSH link in Claude Desktop v2.110.0 or later, so read such a prompt before sending it.